**How Claude is shaped in training, and what temperature changes afterward**

Two ideas help explain the text that Claude, Anthropic's AI assistant, produces: a training technique called RLHF and a generation parameter called temperature.

Reinforcement learning from human feedback (RLHF) takes a pretrained language model and trains it to behave in line with human preferences. Those preferences can include following instructions more effectively or acting more like a chatbot. The human feedback takes the form of a ranking. People put a set of two or more example texts in order, and the reinforcement learning process then encourages the model to favor outputs that resemble the examples placed higher. Anthropic trained Claude with RLHF to make it a more helpful assistant.

Temperature applies at a different stage. It is a parameter that governs how random a model's predictions are while it generates text. At lower temperatures, output is more conservative and deterministic, and it keeps to the most probable phrasing and answers. At higher temperatures, output is more creative and diverse: phrasing varies, and in fiction the answers themselves vary as well. By adjusting temperature, a user can encourage a language model to try rare, uncommon, or surprising words and sequences instead of picking only the likeliest predictions.

The two concepts therefore answer separate questions. RLHF concerns which kinds of output a model was trained to prefer, based on ranked examples. Temperature concerns how closely generation sticks to the most likely predictions.